Backup models never kicked in for a pest-control quoting tool written in Go, although the developer had registered `betafallback.BetaRefusalFallbackMiddleware()`. He also expected it to cover requests that failed with an error.

Claude's client-side refusal fallback middleware (beta) has a defined scope. It handles Create a Message calls made through the SDK's beta namespace, streamed or not. Any other call passes through untouched, so a message created outside the beta namespace gets no fallback. Moving the call to the beta namespace is the first fix.

The second expectation doesn't hold. The only trigger for a retry is a response with `stop_reason: "refusal"`, in any refusal category. When the first request fails with an error, that error comes back as usual and the fallback list isn't used. The quoting tool needs its own handling for those errors.